**Q: I've always kept my tool list frozen for a whole Claude API conversation so I don't lose the prompt cache. Is that still necessary?**

A: Not on the models that support mid-conversation tool changes. This feature lets you add or remove tools between turns of a conversation while preserving the prompt cache. It entered beta on July 24, 2026, for Claude Fable 5, Claude Mythos 5, Claude Opus 4.8, and Claude Opus 5. Include the beta header in your requests:

```
anthropic-beta: mid-conversation-tool-changes-2026-07-01
```

Confirm that your model is supported and that the header is present before you start editing the tool list between turns.